A Claude Code mod's `Image` element, which draws a PNG or raw pixels, has extra conditions when Claude Code runs in tmux inside iTerm2. tmux must run without the `-CC` flag, Claude Code's fullscreen rendering must be on, and `CLAUDE_CODE_ALT_SCREEN_FULL_REPAINT` must be unset. These come on top of the general tmux requirements, such as Claude Code v2.1.310 or later, tmux 3.3 or later, and iTerm2 3.5 or later. If one is missed, the dimmed `alt` text shows.